**`screenshot`, `zoom`, tab members and the rest: required results**

`screenshot` and `zoom` are the only members of Claude's browser use tool (`browser_toolset_20260801`) that require an `image` block in their result. The four tab-management members, `new_tab`, `list_tabs`, `switch_tab` and `close_tab`, each return exactly one `browser_state` block. All remaining members return a `text` block, holding either the member's output or a short acknowledgment like the following:

```text
Clicked element ref_2.
```